The BILL integration for Claude supports two kinds of work, according to its Claude marketplace listing. The first is search, which covers four types of record: bills, payments, invoices and card transactions. The second is summarizing, where Claude reports on what is due, what is outstanding or what is trending.